`applicationToken` is the value returned when a company starts its application to become an Enterprise Frontier Safeguards (EFS) platform on Amazon Bedrock, meaning a company that offers EFS to the customers it serves Claude to. This AWS CLI command returns it:

```bash
aws bedrock start-trusted-access-program-account-application \
  --program-identifier anthropic-efs-platform \
  --region us-east-1
```

The token goes into the link below, which has to be opened within an hour and handled as a secret:

```text
https://portal.anthropic.com/partner-login/aws#applicationToken=<application token>
```